On-demand compaction, a Messages API beta where Claude summarizes a conversation in response to the `compaction` parameter, covers an identical set of models on three platforms: Claude Models on Google Cloud (Anthropic managed), Claude Models on Google Cloud (Google managed), and Microsoft Foundry (hosted on Anthropic). The shared set has seventeen models. It equals the Claude API's list of eighteen with one model removed, Claude Mythos Preview.